# Design note: what keeps a background session alive

In Claude Code, a background session is a complete conversation that runs without a terminal attached. Agent view (`claude agents`, in research preview) displays these sessions but does not host them. A separate supervisor process runs them.

**Terminals are optional.** Since the supervisor does the running, no terminal has to stay open. Closing agent view, closing the shell and starting a new interactive session all leave dispatched work going.

**State lives on disk.** Session state is persisted, so it carries through auto-updates and through restarts of the supervisor itself.

**An exited process is not a lost conversation.** Agent view draws `∙` for a session whose process has exited. The row can still be peeked at to see its latest output. Sending a reply or pressing `Enter` causes Claude to restart the session from the conversation it saved.

**Sleep preserves sessions.** When the machine wakes, session processes resume. The supervisor reconnects to them and does not count the elapsed time as idleness.

**Sleep has one rough edge.** A session caught mid-response at the moment of sleep may be unresponsive afterward. Opening a session that has stopped responding triggers the repair: the supervisor restarts its process, and the session continues the interrupted response from where it broke off.

**Shutdown is different.** Turning the machine off still stops sessions that were running.

| Event | Effect on a background session |
| :- | :- |
| Agent view or shell closed | Keeps working |
| Auto-update or supervisor restart | State persists on disk |
| Machine sleeps | Process resumes on wake |
| Machine sleeps mid-response | May need to be opened to recover |
| Machine shuts down | Running session stops |